Imported project instructions do not take effect right away in Claude Desktop connected to Claude for Government. When you move to a new computer by importing a zip file exported from your old one, which your organization must allow, your projects appear under Projects. Claude won't follow the instructions in those imported projects until you accept them.